A head of IT at a logistics company has rolled Claude out to several departments, and her leadership wants to know what people are accomplishing with it and what the company is paying. She wonders whether Anthropic offers anything built for that question.

On September 10, 2026, Anthropic announced smart reports for Claude, available in beta. The feature is aimed at IT staff and admins, and it is offered on Enterprise plans. A smart report shows the work getting done with Claude, what it costs, and where sessions run into friction.

Because her company is on an Enterprise plan, it has the right account type. She needs the organization's Owner to turn the feature on, since it is off until then. After that, an admin can request a report for a chosen team, and it arrives in a few hours.